To tell which Google Cloud offering a piece of Anthropic SDK code connects to, look at how its client is named. Code for Claude Models on Google Cloud (Anthropic managed) uses `googlecloud.NewClient()` in Go, `GoogleCloudBackend` in Java, `google_cloud::Client` in Rust, `AnthropicGoogleCloudClient` in C#, `Anthropic::GoogleCloudClient` in Ruby, or `Anthropic\GoogleCloud\Client` in PHP. In the same order, code for Claude Models on Google Cloud (Google managed) uses `vertex.WithGoogleAuth()`, `VertexBackend`, `vertex::Client`, `AnthropicVertexClient`, `Anthropic::VertexClient`, or `Anthropic\Vertex\Client`. These are the per-language forms of `AnthropicGoogleCloud` for the Anthropic managed offering and `AnthropicVertex` for the Google managed one.